**`wag` among other MCP credentials**

A credential of type `wag`, which enables workload authorization grants (beta), is treated like any other MCP credential in Claude Managed Agents when more than one credential matches a server. That covers two situations: duplicates inside a single vault, and matches spread across several vaults that a session references. The general MCP credential rules decide both.